**Q: I never touched any workflow size option in Claude Code. What am I getting out of the box, and what should I pick if I want workflows to spend less?**

With nothing set, `workflowSizeGuideline` defaults to `"medium"`, which asks Claude to aim for fewer than 10 agents in the dynamic workflows it writes. The exception is a Pro plan sign-in on Claude Code v2.1.271 or later, where the default is `"small"`, meaning fewer than 5 agents.

To bound what a workflow spends, choose `"small"` in a settings file:

```json
{
  "workflowSizeGuideline": "small"
}
```

Keep in mind that Claude Code sends this value to Claude as advice. It is not an enforced cap on the number of agents.